Dock status in a bike-share operator's dispatch agent sometimes shows up six minutes late, exactly when the overnight route optimizer finishes. The status comes through the MCP connector, and the optimizer is an async tool call on the Claude Messages API.

The cause is the wait tool, which Claude calls when it has nothing else to do until a result arrives. The application normally leaves that call unanswered until the slow job ends, and no request is open during that time. In the late cases, the response stopped with `stop_reason: "tool_use"` and held both a wait call and an `mcp_tool_use` block with no result.

The API runs such a call, or a `server_tool_use` call with no result, only when the application sends the next request. Holding the wait therefore delays it. In such a response, the agent should answer the wait call right away, together with the other `tool_use` blocks.